**Q: How often should I attack my own guardrails in a non-promptable Claude product, and does anyone need to write anything down?**

The schedule follows events. For a non-promptable offering on Claude Platform, the limit is the restriction your product enforces on what end customers can send or see, and testing it means trying to break it. Do that before launch, then again each time one of these changes:

- the model
- the prompt
- a feature

A feature update to, say, a travel-itinerary tool calls for a new attempt even when the model and prompt stay the same. As for writing things down, yes: keep a record of the results.